**Does my test server for connector sign-up with Claude reuse the production OAuth app? And do I have to publish anything?**

Give it a separate app, and you don't need to publish that app. For the beta flow where people sign up with Claude while adding your connector, the test server is a copy of your connector and authorization server that your listing doesn't use. In the Claude Console, create another OAuth app with the same client type as your real one (a confidential client, if that's what production uses) and configure it the same way. Register the test server's redirect URI on it, then configure the test server with the test app's client ID.